**Tasks that stay idle after you reactivate a subscription**

If your nightly or weekly cloud runs in Claude Code stopped and haven't come back after you reactivated your plan, switch them on again yourself. Cloud scheduled tasks, the research preview feature previously called routines, are placed on hold while a Claude subscription is paused. No runs happen during that period, and re-enabling the tasks is your step once the pause ends.